**Batch-running `claude -p` across repos other people wrote. How do I stop their hooks from executing?**

A `claude -p` run is non-interactive, so Claude Code skips the workspace trust dialog and runs whatever hooks the repository's settings files define. Before scripting it over code you didn't write, take one of three precautions.

First, you can read the repository's `.claude/` settings files and see which hooks they declare. Second, you can start Claude Code with the `--bare` flag. Third, you can switch hooks off for that single run by passing a settings override:

```bash
claude -p --settings '{"disableAllHooks": true}'
```

The precaution matters because command hooks are shell commands that run under your full user permissions, with access to every file your account can reach.